`session_id` and `error.type` are the two alternative outcomes that a `deployment_run` record carries in Claude Managed Agents (beta). The record describes one trigger attempt, scheduled or manual, of a deployment that runs an agent on a cron schedule. With `session_id`, it points to the session that the attempt created. With `error.type`, it names the failure. Example values include `session_rate_limited_error`, `vault_not_found_error`, `environment_archived_error` and `agent_archived_error`, and these four are examples rather than a complete list.